**The back end's role in a sandboxed agent deployment**

Your back end owns token refreshes when an agent in a sandbox works for a Linked billing customer. It keeps the refresh token, which is never given to the sandbox, and it sends the sandbox each new OAuth access token. This arrangement runs on Claude Platform OAuth, a Beta Service. Read section 4.1(b) of the Linked Billing Beta Terms before you run an agent this way, and bring any question about that text to your Anthropic account team.